**Q: Where does the review crew get the number of approvals it demands? And if a PR renames a file out of a critical area, I'd expect it still needs two people. Does it?**

Yes, it needs two. In Anthropic's pr-review-crew quickstart, the number is two whenever GitHub's own list of changed files touches a critical area, and old file names are included in that test.

The number that `review-crew / people` needs comes from the crew's mark for the current head. The mark is a check run named `review-crew / mark`, which says which head the crew last reviewed to the end and how many people must approve. Until the crew has marked the current head, `review-crew / people` waits.